Getting a reply as a single string from a succeeded Claude API Message Batch result takes a filter and a join in Ruby. The reply is a list of blocks, so select the ones whose type is the Symbol `:text`, take their text and concatenate it. The Ruby SDK exposes that list as `result.message.content`.

```ruby
client.messages.batches.results_streaming(batch.id).each do |entry|
  result = entry.result
  next unless result.type == :succeeded
  puts result.message.content.filter_map { |block| block.text if block.type == :text }.join
end
```